Getting all rows of a Claude Enterprise cost report can take more than one request. Callers using the SDK or the `ant` CLI write nothing extra, since those tools retrieve the pages automatically. A cURL caller of the Usage and Cost Analytics API's beta project and project tag report repeats the identical request, copying `next_page` from the latest response into the `page` parameter. The signal to stop is a response in which `has_more` equals `false`.